**Q: Our Datadog alerts already land in Slack. What does actually connecting the monitoring tool add for claude-tag-oncall?**

Connecting it replaces stale alert text with live monitor state and thresholds. The claude-tag-oncall plugin, which supplies oncall skills for @Claude in Slack, names Datadog, Grafana, CloudWatch and New Relic as metrics and monitoring tools. According to its README, a connection to one of them also unlocks splitting a signal by service, region or version, the series behind every chart, and deploy and event overlays. The plugin can work directly from alerts that post into Slack, but without a monitoring connector it has no live metric access and cannot establish onset, magnitude or scope.